Each evening, a tutoring company grades student essays against one long rubric using the Message Batches API, Claude Platform's asynchronous way of processing requests. The developer saved the rubric for reuse with the default lifetime and sees fewer reuses than hoped on jobs that run for half an hour.

Prompt caching stores a prompt prefix for a limited lifetime, or TTL, and comes in two durations: 5 minutes by default, or 1 hour. For batches, the 1-hour cache is typically the better choice, because batch requests commonly take between 5 minutes and 1 hour to complete. The longer lifetime can improve cache hits, though hits in batches stay best-effort. Writes differ in price: 2x base input tokens for the 1-hour cache, against 25 percent above base for the 5-minute one. The developer should write the rubric with one request carrying a 1-hour cache block, then submit the rest once it completes.